`skillOverrides` is a Claude Code setting that controls how visible a skill is, and version 2.1.129 is the release that made it work. Three values are described for it. `off` hides the skill from both the model and the `/` menu. `user-invocable-only` hides it from the model only. `name-only` collapses the skill's description.

```
off
user-invocable-only
name-only
```